An auction house's lot description service still pins `claude-opus-4-5-20251101` and scrapes fields out of prose with regular expressions. The maintainer wants guaranteed-shape JSON requests instead and assumes a model upgrade must come first.

No upgrade is needed to start. Structured outputs, the Claude API feature that has replies follow a JSON schema, supports that model. The supported Opus models are `claude-opus-4-5-20251101`, `claude-opus-4-6`, `claude-opus-4-7`, `claude-opus-4-8`, `claude-opus-5`, `claude-opus-5-5` and `claude-opus-5-6`. On the Sonnet side, the list is `claude-sonnet-4-6`, `claude-sonnet-5`, `claude-sonnet-5-5` and `claude-sonnet-5-6`.

The maintainer can add a `json_schema` format under `output_config` now and later move to any ID above. Two cautions apply: parse the JSON only when `stop_reason` is `end_turn`, and expect some troubleshooting causes to differ on Claude 5.5 and earlier models.